Alone among the models in Anthropic's pricing table, Claude Haiku 5.5 charges according to prompt size. The dividing line is 100,000 tokens, and all five rates are five times higher above it.

| USD per million tokens | Prompts up to 100,000 tokens | Prompts over 100,000 tokens |
| :-- | :-- | :-- |
| Base input | $0.10 | $0.50 |
| 5-minute cache writes | $0.125 | $0.625 |
| 1-hour cache writes | $0.20 | $1 |
| Cache hits and refreshes | $0.01 | $0.05 |
| Output | $0.50 | $2.50 |